**What is `schema_compilation_rate_limit_exceeded`? It showed up on a Claude API 429, and we use structured outputs with a freshly generated schema per request.**

That error code concerns the JSON output schemas used with structured outputs. The Claude API compiles those schemas, and each organization has a share of the time available for that work. A 429 with `schema_compilation_rate_limit_exceeded` means your organization has used up its share.

You have two remedies: retry later, or send fewer different schemas. Since you generate a new one for each request, the second is worth pursuing. See whether many of your requests can share the same schema, which lowers the number of distinct ones you submit.